**Scope of a Claude Enterprise domain claim**

A domain claim in Claude Enterprise covers the domains that were verified on the organization at the moment the admin initiated it. A domain verified afterward is not added, so its accounts are neither notified nor migrated under the running claim. Only one claim can be in progress at a time. To migrate accounts on the later domain, the admin waits for the current 30-day window to end, verifies the domain if that isn't done, reviews its accounts, and initiates a new claim. That claim has its own 30-day window and sends the same email and in-product notifications.